Claude can regenerate sections, adjust color schemes or restructure content in presentation materials based on the user's feedback. When the output in Claude.ai isn't quite right, the user should be specific in the request about what to change. Claude Academy's "Turn research into presentations" use case describes this as working iteratively: the user reviews a version, states the needed change and has Claude revise it.